**Q: My MCP server returns "Bad Request" on bad input and "Internal Server Error" when something breaks. Those are standard messages, so is that enough for Anthropic's connector directory?**

No. Generic errors such as "Internal Server Error" or "Bad Request" with no detail fail Anthropic's review of an MCP connector.

Validate inputs, and return actionable error messages when they're wrong. For instance, say which parameter was invalid and what value the tool expects. Silently accepting invalid data isn't the way around this either, since the server should catch it and report it.

There's a matching requirement for the normal case: every tool must return a successful response when it's called with valid parameters.